**What `Resource` value goes with the Safety Cases actions?**

*Workspace ARNs on Claude Platform on AWS contain both a region and a workspace ID, so I planned to paste one into my reviewer's statement. Is that the right value?*

No. Use `Resource: "*"`. The four Safety Cases actions (`RevealAccountComplianceReviewCases`, `RevealAccountComplianceReviewNotices`, `RevealAccountComplianceReviewItem`, and `RespondToAccountComplianceReviewCase`), which cover review of messages flagged by automated safety monitoring, are account-scoped. An IAM policy cannot narrow them to the Safety Cases of a single workspace or a single region.

Since the grant always spans the organization, the decision is about who receives it. Choose only principals you trust with every Safety Case and every flagged message your organization has.